A support ticket reaches Darnell, who administers Claude for a consulting firm. An analyst left a bag with a laptop on a train, the laptop was approved to control Claude Code sessions remotely, and the analyst can't get into the Claude account.

The self-service fix under Trusted Devices for Claude Code Remote Control is for the member to select **Log out of all devices** in account settings, but that requires signing in. When the member cannot sign in, an admin steps in. Darnell opens the admin console and uses **Sign out everywhere** for the analyst, which revokes every session and every enrolled device for that member.

The revocation covers all of the analyst's devices, including the phone still in their pocket. Afterward the analyst re-enrolls the devices they still have.